**I rotated the key for our observability vendor and Claude API trace export now shows a 403. A coworker says the URL must be wrong. Who's right?**

The status points to credentials, not the URL. When the Claude API delivers OpenTelemetry spans to a destination (your configured OTLP endpoint), "HTTP error (status 401)" or "HTTP error (status 403)" most likely means a wrong authentication header. Open the destination in the Claude Console, enter the new key in the header value, and click **Save**.

Your coworker's theory fits a different code. "HTTP error (status 404)" likely means a wrong path in the **OTLP endpoint URL** or the **Traces endpoint URL**. The API doesn't retry deliveries that fail with 401, 403 or 404.